The Slack × Claude Managed Agents webhook bridge, found at `managed-agents/slack` in the anthropics/claude-quickstarts GitHub repository, uses an ngrok tunnel during local development. Running `ngrok http 3000` gives it a public URL, so Slack can reach `/slack/events` and Anthropic can reach `/managed-agents/webhook`. The production notes in the quickstart's `skill.md` cover this tunnel in one line: "Replace ngrok with a real deploy. Nothing else changes." That remark applies to the hosting step, and the same notes list separate changes for multiple instances, multiple workspaces and threaded conversations.